**`default_config.enabled` for MCP servers, and limits on custom tools**

On an MCP toolset in Claude Managed Agents (beta), `default_config.enabled` determines whether the server's tools are on without being named. By default the toolset enables every tool the server exposes. Set the field to `false` (Java and PHP: `defaultConfig.enabled`; C# and Go: `DefaultConfig.Enabled`) and enable tools by name, and anything the server adds later stays off. MCP servers the agent does not use should be removed. Custom tools are limited differently. Your application runs them, so it should validate each call's input and restrict what the tool can touch.